Owen owns two food trucks and has a pile of unsorted transactions in Kick. Looking at them is not enough for him, and he wants to know whether a Claude connection has tools for making changes as well as for searching.

The Kick plugin in the Claude marketplace is listed with the line "Search, categorize, edit, and report in Kick," and alongside its query tools it includes seven action tools whose names end in `_act`:

```
transactions_act
transactions_transfer_matches_act
transactions_document_links_act
categories_act
classes_act
counterparties_act
rules_act
```

Three of them start with `transactions_`: the general `transactions_act`, one named for transfer matches and one named for document links. The other four are named for categories, classes, counterparties and rules. Owen can find the full list on the Kick plugin page at claude.com/marketplace/plugins/kick-co.